An online shop generates product descriptions on Claude Sonnet 5.6 and sends no system prompt. One output refers to how fast the model writes, so the developer hunts for an option to remove whatever caused it and asks finance to watch the bill.

The cause is a short note that the Claude API adds to the system prompt. It tells Claude Sonnet 5.6 its approximate writing speed, which the model uses for rough time estimates. The note is delivered even when a request has no system prompt, and there is no request parameter that turns it off.

Finance has nothing to watch, since the note's text isn't billed. It does take up space: it counts toward the context window and toward any task budget, so the shop should leave a little room when packing requests close to either limit.